**Q: Nothing was thrown out of the Claude Cookbooks' race.jsonl run, so I take it cold caches weren't a problem there. Is that so?**

Yes. In `race.jsonl`, the final run for the Claude Cookbooks latency optimization notebook, 16,632 task attempts were run and all 16,632 count, across 3 rounds and 36 settings. Every line ran with prompt caching on, and each setting's cache was written before its tasks started. As a result, no counted attempt found the cache cold.

The `sweep.jsonl` file in the same folder differs on this point. It also ran with caching on, but 67 of its attempts were left out by rule because the cache was cold on the first request.